An organization that treats Claude usage as part of its software supply chain security can look to Safeguard. That provider surfaces vulnerabilities and risks, offers AI-driven remediation across the lifecycle, and monitors Claude usage within its AI-native approach by connecting to the Claude Compliance API. In Claude Enterprise, enabling that API is reserved for the Primary Owner, while Owners can create access keys limited to their own organization.